Two clients follow the same real-estate listing agent: a live console for the developer and a small reporting job that only needs to look in now and then. Neither uses an SDK.

Claude Managed Agents lets raw HTTP clients read a session's events in two ways. The console suits the server-sent events (SSE) stream at `/v1/sessions/$SESSION_ID/events/stream`, opened with `curl -N`. The reporting job suits polling, a plain GET on `/v1/sessions/$SESSION_ID/events`.

```bash
HEADERS=(
  -H "Content-Type: application/json"
  -H "x-api-key: $ANTHROPIC_API_KEY"
  -H "anthropic-version: 2026-10-21"
  -H "anthropic-beta: managed-agents-2026-04-01"
)

# Stream
curl -N https://api.anthropic.com/v1/sessions/$SESSION_ID/events/stream \
  "${HEADERS[@]}"

# Poll
curl https://api.anthropic.com/v1/sessions/$SESSION_ID/events \
  "${HEADERS[@]}"
```

Both requests send the same headers, including the beta header `managed-agents-2026-04-01`. Polled results are paginated, so the reporting job adds a `page` query parameter when it needs the next page.